**`auto` does not remove the need for an approval handler**

`auto` is the Claude Managed Agents (beta) permission policy under which the server evaluates each tool call and then allows it, denies it or asks you. The third outcome occurs when the server reaches no determination. The call's `evaluated_permission` is then `"ask"`, and it waits exactly as a call would under `always_ask`, the policy that holds every call for approval. An application using `auto` should be ready to send `user.tool_confirmation` events for such calls.